**`client.beta.agents.create` for a coordinator with an advisor (Python)**

`client.beta.agents.create` in the Anthropic Python SDK defines a Claude Managed Agents agent. With a `multiagent` block of type `coordinator`, it creates an agent that delegates to specialist agents and consults an advisor, a stronger model called mid-turn. The call needs the `managed-agents-2026-04-01` beta, and the typed roster shape needs `anthropic>=0.121.0`. The agent IDs below are abbreviated placeholders.

```python
import anthropic

client = anthropic.Anthropic()
WORKER_MODEL = "claude-sonnet-5-5"
ADVISOR_MODEL = "claude-opus-5-5"

client.beta.agents.create(
    name="research_coordinator",
    model={"id": WORKER_MODEL},
    system="Delegate research to your specialists, then synthesize their reports.",
    tools=[{"type": "agent_toolset_20260401"}],
    multiagent={
        "type": "coordinator",
        "agents": [
            "agent_01Res...",
            {"type": "agent", "id": "agent_01Aud...", "version": 3},
            {"type": "advisor", "model": ADVISOR_MODEL},
        ],
    },
    betas=["managed-agents-2026-04-01"],
)
```